A public library's reference desk assistant routes some follow-up questions from `claude-sonnet-5-5` to another Claude model. A junior developer sees reports of discarded reasoning and proposes trimming old turns to make them go away.

Before changing anything, read the `reason` on each `thinking_dropped` entry in `input_transformations`, the array that the Claude API returns with the `thinking-binding-controls-2026-08-01` beta header. Two reasons are not bugs in the assistant's code. `model_binding_mismatch` means that the current model can't read thinking blocks from the model that produced them. `organization_binding_mismatch` means that another account produced the block, so the API dropped it.

After `model_binding_mismatch`, keep sending the whole conversation; the trimming proposal is the wrong response. The reason that does call for a code fix is `prefix_binding_mismatch`, which says that the content before a thinking block isn't what the block recorded.